**Retiring a hand-tuned reasoning allowance**

For a meal-planning service on an earlier Claude model, a developer kept a table of token counts: a small reasoning allowance for swapping one ingredient, a large one for a week of menus under a budget. Moving to Claude Sonnet 5, she asks what numbers to enter.

That table belongs to extended thinking, the manual mode on earlier models where the developer fixes the amount with `budget_tokens`. Claude Sonnet 5 uses adaptive thinking instead. The model itself decides how much to think, and the feature is on by default, so she has nothing to enable.

Her control is now the `effort` parameter, which steers how deep the thinking goes and defaults to `high` for Claude Sonnet 5 on the Claude API. She replaces the token table with an effort level for each kind of request.